A developer building release-notes automation for a mobile banking app has settled the agent's design. It reads a mounted repository, looks up issues in Linear, and calls a translation service with an API key. She now has three secrets and is unsure where each one goes.

In Claude Managed Agents, credentials are collected at session setup, a session being one run of the agent. They bind at `sessions.create()`. Each kind has its place:

- **MCP servers:** use a vault, the store for credentials, either an existing one or one made with `vaults.create()`. Call `vaults.credentials.create()` once for each MCP server that the agent declares, here Linear.
- **API keys the job uses:** add an `environment_variable` credential, here for the translation key.
- **Repository mounts:** supply an `authorization_token` for each one, here for the `github_repository` mount holding the app's code.